**The `tool_choice` parameter and its four types**

`tool_choice` is the Claude Messages API parameter that controls whether Claude calls a tool. Its four types are:

- `auto`, the default, which lets Claude determine whether to call a tool.
- `any`, which forces a call to one of the provided tools.
- `tool`, which forces a call to the tool you name.
- `none`, which prevents tool calls.

The two forcing types work only on models that accept forced calls, such as Claude Haiku 5.5. Claude Opus 5.6 is among the models that return a 400 error for them.

```json
{ "tool_choice": { "type": "auto" } }
```